Type checker output from `pyright` or `mypy` works as a cross-check when moving the Claude API's Python SDK, `anthropic`, from 0.x to 1.x. Almost every required edit is mechanical, and the checker flags nearly all of them. Two limits apply. The 1.x package has to be installed first, and "nearly all" is not "all", so the output confirms a search-based inventory of call sites and does not replace it.